**Questions and answers: is a task fair to grade?**

These answers follow `references/audit.md`, the audit guide of the eval-audit-and-sweep skill in Anthropic's anthropics/cwc-workshops repository.

*How is an unclear pass condition detected?*
Read three or four tasks with their expected answers and ask whether two independent domain experts, looking at the same model output, would agree on pass versus fail. Criteria such as "write a good summary" or "respond helpfully" allow reasonable disagreement, so their scores mix grader opinion with model capability.

*Is vagueness the only failure?*
No, the guide names two. An under-specified task lacks a clear success criterion or leaves a required output, filename, format or target unstated. An over-specified task is effectively a step-by-step recipe with no decisions left for the model.

*Does a task that every model fails show real difficulty?*
More often it shows a broken task. Each task should come with a worked solution or gold answer that actually passes the grader, and running that reference through the grader is the spot-check.

*Can such problems be found automatically?*
The skill supplies a prompt template for a per-task LLM auditor, one model call per task. It receives the task prompt, the reference answer and a description of how the grader decides pass or fail, and it is asked to be conservative. Two of its flags read:

```
- ambiguous: could two careful experts reasonably disagree on the correct answer?
- gold_suspect: does the reference answer look wrong, incomplete, or arguable?
```

The other five are `answerable_from_memory`, `grader_too_strict`, `grader_too_lenient`, `trivially_cheatable` and `other`. The JSON reply carries `task_id`, a `flagged` and `reason` value per flag, and an `overall` verdict of "ok", "review" or "broken".